**Keeping reading on the cheaper model in threads and runs**

A research lead in Claude Managed Agents (beta) delegates in two ways: it spawns threads, each with an isolated context, and it starts workflow runs for work with many pieces. To direct reading to a low-cost agent on both routes, roster that previously created `worker` twice and disable inline agents in each place. The Python SDK takes this configuration through `multiagent`:

```python
lead = client.beta.agents.create(
    name="Research lead",
    model="claude-opus-5-6",
    multiagent={
        "type": "multiagent_20261001",
        "subagents": {"type": "enabled",
                      "predefined_agents": [worker.id, {"type": "self"}],
                      "inline_agents": {"type": "disabled"}},
        "workflows": {"type": "enabled",
                      "predefined_agents": [worker.id],
                      "inline_agents": {"type": "disabled"}},
    },
)
```